The WeTransfer plugin for Claude is able to share a single file or many files at once. What comes back to the user is a ready-to-share download link. A request covering one document and a request covering several documents and images from the chat therefore both fall within what the plugin does.